`environments.processWork` alone does not let a self-hosted sandbox worker run a session on Claude Models on Google Cloud (Anthropic managed). That IAM permission covers polling for and handling work items, and the worker needs further permissions beyond it. Examples are `sessions.get` for reading the session and its events, `sessions.update` for sending tool results, and `skills.get` for downloading the agent's skills.